**Running tools without a message thread**

An agent built on the SDK's beta tool runner gets a Claude API message thread (beta) without asking for one, meaning its conversation is held on the server for a short time. When the runner made that thread itself, it goes on unthreaded after a `thread_unsupported_request` error, because `continue_unthreaded` is its default. To use no thread at all, opt out at the moment the runner is created. TypeScript code writes `toolRunner({ ..., thread: false })`, and Python code writes `tool_runner(..., thread=False)`, with `...` representing the remaining parameters.